Graceful error handling in Claude API tool use means returning an informative error message to Claude when a tool it called fails. The purpose is to let Claude adapt its approach. Suppose Claude calls a developer-defined `get_weather` tool and the lookup finds no match for the location. A message such as "No location matched; provide a city and state, e.g., San Francisco, CA" gives Claude something concrete to correct, whereas the single word "failed" says nothing about what to change.